**My understanding is that connecting QuickBooks and Google Drive to Claude for Small Business won't let my staff see files they're locked out of today. Is that right? And is our data used for training?**

You have it right. Anthropic says your existing software permissions hold in Claude for Small Business. If an employee can't see something in Intuit QuickBooks or Google Drive today, they can't see it through Claude either. On training, Anthropic states that by default it doesn't train on your business data on Team and Enterprise plans. That statement names those two plans specifically and describes a default. Anthropic directs readers to its Trust Center for the full details on these controls.